Curve, digest and signature encoding are three blanks in the config file of a craft brewery's inventory platform, where a developer is wiring a generic signature library to check Anthropic's signed log statements.

For checkpoints of the Access Transparency transparency log (beta, Compliance API), the key's `algorithm` field fills in the blanks. When it is `ecdsa_p256_sha256`, the signature is ECDSA P-256, encoded as ASN.1 DER, computed over the SHA-256 of the note body (every byte before the checkpoint's blank line, trailing newline included). The key's `verifier_key` string has the form `<origin>+<key_hash>+<base64 key>`, and its base64 part decodes to the type byte `0x02` followed by the DER-encoded public key.

Custom wiring may not be needed. The log follows the C2SP tlog-tiles format, and any tlog-tiles tooling that supports ECDSA note keys accepts the `verifier_key` string. The Go module `github.com/transparency-dev/formats` is one example.